A tax-preparation helper is getting a two-tier design: Claude Sonnet 5.6 for routine questions and Claude Opus 5.6 for complicated returns. The developer asks whether a conversation can move in both directions, or to an older backup, with reasoning intact.

Whether replayed `thinking` blocks are used depends on which model produced them. Both models read blocks from Claude Opus 5.5, Claude Sonnet 5.5, Claude Haiku 5.5, Claude Opus 5 and earlier Opus, Sonnet and Haiku models. Claude Opus 5.6 additionally reads those of Claude Sonnet 5.6, Claude Fable 5.2 and Claude Mythos 5.2.

Outbound, only one route preserves their blocks: Claude Sonnet 5.6 to Claude Opus 5.6. Every other move away from either, including Claude Opus 5.6 down to Claude Sonnet 5.6, drops them for that request, though the request itself succeeds. These rules have not yet been observed directly.